**OpenAI Python client, Claude Sonnet 4.6. No `thinking` argument on `create()`. How do I pass it?**

Use `extra_body`. The OpenAI SDK defines no `thinking` parameter, so with Anthropic's OpenAI SDK compatibility layer for the Claude API, the setting travels as an additional field in the request body. This Python example enables thinking on Claude Sonnet 4.6 with a budget of 2,000 tokens:

```python
import os

from openai import OpenAI

client = OpenAI(
    api_key=os.environ.get("ANTHROPIC_API_KEY"),
    base_url="https://api.anthropic.com/v1/",
)

response = client.chat.completions.create(
    model="claude-sonnet-4-6",
    messages=[{"role": "user", "content": "Who are you?"}],
    extra_body={"thinking": {"type": "enabled", "budget_tokens": 2000}},
)
```

Claude 5 and later models and Claude Mythos Preview think by default, so omit the field for those.